An administrator at a customer-support chatbot vendor runs a terminal command to register the company's Google Cloud bucket, and the request is refused. A block of output appears, and she considers redoing the call in cURL to see what the server really said.

Repeating the call isn't needed. She is using the `ant` CLI with the Admin API to set up customer-owned storage, the Enterprise Frontier Safeguards (EFS) beta feature that keeps a workspace's Sealed Safety Data in a bucket in your own cloud account. When the API refuses one of these requests, `ant` prints the whole response body.

The field to find in that output is `error.details.error_code`, the `error_code` value nested under `details` inside `error`. If the refusal is a 401 error, she should get a new `org:admin` access token, because the token is short-lived.